An authentication error from an MCP server during a Claude Managed Agents session (beta) can occur even though a vault, the user's credential collection, was attached. One cause is that none of the vault's MCP credentials corresponds to that server. The platform does not skip the connection in that case: it tries without authentication, which fails when the server demands it. The field that decides whether a credential corresponds to a server, and the one to check, is `mcp_server_url`.